**Two Anthropic tests of the prompt improver, compared**

The prompt improver is a tool in the Anthropic Console that has Claude automatically refine a developer's existing prompt using advanced prompt engineering techniques. Anthropic describes it as ideal both for hand-written prompts and for prompts that began life on other AI models. When it announced the tool on October 14, 2024, Anthropic reported two of its own tests, each built on Wikipedia articles.

| | Classification test | Summarization test |
|---|---|---|
| Task | Match article titles to a sentence pulled from an article at random (multilabel classification) | Write summaries within a specific word count range |
| Material | 500 Wikipedia articles and titles | Ten Wikipedia articles |
| Model | Claude 3 Haiku | Reported as "Claude," with no version named |
| Measure | Accuracy | Adherence to the word count instruction |
| Result | Up 30% over the original prompt | 100% after the prompt was improved |

The two results are stated in different terms. The 30% figure is a change: it compares Claude 3 Haiku's accuracy on the improved prompt with its accuracy on the original one. The 100% figure is a level reached after the prompt had passed through the improver.

The tests also measure different qualities. The first asks whether the titles were matched correctly, while the second asks whether a length instruction was obeyed. The sample sizes differ as well, at 500 articles against ten.